Keeping `POST /v1/messages` open while closing `POST /v1/messages/batches` and `POST /v1/files` is a useful setup for a Claude Platform on AWS workspace whose Zero Data Retention (ZDR) data must not be stored server-side. Those two creation routes map to the IAM actions `CreateBatchInference` and `CreateFile` in the `aws-external-anthropic` namespace. A Deny on both, with the workspace ARN as its resource, is the feature-lockdown policy for a ZDR-sensitive workspace. Inference permission still has to come from a separate Allow policy, and the remaining file and batch actions are untouched unless they are denied too.